**Q: I see `advisorModel` in a teammate's Claude Code settings. What does it do, and is it active for me if I never set it?**

`advisorModel` is the Claude Code setting that decides which model answers when Claude calls the advisor tool, which runs server-side. The key has no default value, and while it is unset the advisor is off, so nothing is active for you unless one of your settings files sets it or you start a session with `--advisor`. Removing the key is also how you turn the advisor off again.

Before you copy your teammate's setup, note that the advisor is deprecated and turns off starting in January 2027.